Priya runs IT for a logistics company that uses Claude. A support ticket arrived containing only a string that began with `user_`, and she needed to know which colleague it belonged to. Her first instinct was to message team leads one by one and ask whether anybody recognized it.

The Claude API has an endpoint for this lookup. Get User, documented in the beta organization part of the API reference, retrieves one member of the organization when given that member's user ID. The request is an HTTP GET with the ID placed in the path:

```
GET /v1/organizations/users/{user_id}
```

Priya substitutes the ID from the ticket for `{user_id}` and sends the request to `https://api.anthropic.com`. The reply describes that single member, and the example reply includes a name and an email address, which is what she needed to route the ticket.